A user gets the chance to add an overlooked call or drop an unwanted one before any research begins on the week's external meetings. To allow this, Claude displays the list it has gathered (company, day, time, attendees) and asks what is missing or should be left out. The check is Step 2, "Confirm the Meeting List", of the weekly-prep-brief skill in the partner-built Common Room plugin.